To tell whether a slow tool call in Claude Code was waiting for approval or busy running, compare the durations on the child spans of its OpenTelemetry trace, a beta feature. Time lost to the permission decision shows up as `duration_ms` on `claude_code.tool.blocked_on_user`, and time inside the tool body shows up as `duration_ms` on `claude_code.tool.execution`. The overall wall-clock figure, wait and execution together, sits on the parent `claude_code.tool` span next to the `tool_name` attribute.